To get from an incoming prior authorization request to a recommendation of APPROVE, DENY or PEND, a payer review first gathers the request information and validates the provider's credentials and the codes. It then searches coverage policies, extracts clinical data and weighs medical necessity against the policy criteria. In Anthropic's anthropics/healthcare repository, this sequence is Subskill 1 (Intake & Assessment) of the prior-auth-review-skill, and its instructions are in `references/01-intake-assessment.md`. According to the skill's README, default mode never recommends DENY, and every recommendation needs confirmation by appropriate professionals.